# On-call notes: backing out a bad custom Agent Skill version

**Situation.** A Python service calls Claude Opus 5.6 (`claude-opus-5-6`) through the Messages API with a custom Agent Skill, an uploaded folder of instructions and scripts. A faulty version was just uploaded.

**Why production is affected.** The service's `container` entry has no `version` field. Leaving it out behaves like `"latest"`: both select the newest version, so an upload from anyone in the workspace takes effect at once. That setting suits development, and production should pin a version.

**What the service logs.** Its handler separates Skill errors from other bad requests:

```python
try:
    response = client.messages.create(
        model="claude-opus-5-6",
        max_tokens=4096,
        container={"skills": [{"type": "custom", "skill_id": "skill_01AbCdEfGhIjKlMnOpQrStUv"}]},
        messages=[{"role": "user", "content": "Process data"}],
        tools=[{"type": "code_execution_20250825", "name": "code_execution"}],
    )
except anthropic.BadRequestError as e:
    if "skill" in str(e):
        print(f"Skill error: {e}")
    else:
        raise
```

Lines beginning `Skill error:` come from errors whose text contains `"skill"`. All other bad requests are re-raised.

**Before deleting anything,** check whether the admin tooling sends the `skills-2025-10-02` beta header, because the delete rules are opposite.

- Without the header, deleting the Skill removes it along with every version, good ones included. Deleting a Skill's only version returns a 400 error; upload a replacement version first, or delete the whole Skill.
- With the header, deleting the Skill returns a 400 error as long as any version exists. Deleting the only version succeeds and leaves a Skill with no versions.

**Preferred fix.** Set `version` to the `skver_...` ID of a known good version and redeploy.